A graduate student building a lab assistant wants to watch Claude operate desktop software before committing to the idea. He has spent an evening deciding how to assemble a test desktop and would rather run something that already works.

The relevant Claude Platform feature is the computer use tool, which lets Claude take screenshots and control the mouse and keyboard. It is client-side: the developer's application runs every call in an environment the developer controls, so a working environment is needed from the start. Anthropic publishes a reference implementation that is complete and Docker-based. It lives on GitHub in the `anthropics/claude-quickstarts` repository, inside the `computer-use-demo` directory:

```
https://github.com/anthropics/claude-quickstarts/tree/main/computer-use-demo
```

Starting from `computer-use-demo` gives the student a full implementation to try first, before he writes his own.